**Where can I see the old Managed Agents self-hosted sandbox code as it was before it left claude-cookbooks?**

Look at commit `a4b0d89` of anthropics/claude-cookbooks. The last version of the Claude Managed Agents self-hosted sandboxes code that lived in that repository is there, under `managed_agents/self_hosted_sandboxes`:

https://github.com/anthropics/claude-cookbooks/tree/a4b0d89061bc65769fea7947c080b3b11d938515/managed_agents/self_hosted_sandboxes

That snapshot predates the move to anthropics/claude-quickstarts, so it reflects the older layout, with directories named `cf/` and `cf-worker/` rather than `cloudflare-containers/` and `cloudflare-worker/`. The examples now live in claude-quickstarts under `managed-agents/self-hosted-sandboxes`.